Responsive utilities in CSS frameworks such as Bootstrap and Tailwind speed up development by supplying consistent breakpoint conventions and pre-tested responsive patterns. Anthropic's article "Build responsive web layouts" (October 10, 2025) points out the limit: developers are locked into predefined breakpoints that may not suit a given design. A framework's tablet breakpoint might trigger at 768px when the content actually needs adjusting at 850px. Changing these breakpoints usually requires project-wide configuration changes that affect every responsive utility in the codebase.